`anthropic_beta_claude_tag_slack_workspace`, a resource of the Anthropic Terraform provider, can erase existing configuration on its first apply. A Slack workspace may already store Claude Tag settings, for example ones made in claude.ai. The first apply clears any stored `enabled`, `instructions`, `model`, `environment_id` and `guest_policy` that the `settings` argument leaves out. The Terraform plan does not list these removals. Once cleared, a setting is inherited, and its old value cannot be restored.